Oversight of how employees use Claude inside Excel, PowerPoint, Word, and Outlook is available to security teams on Claude Enterprise plans, according to Anthropic's December 16, 2026 announcement. Activity from these Microsoft 365 add-ins can be streamed to an OpenTelemetry collector belonging to the organization. For reviewing the add-in sessions themselves, the team uses the Compliance API.